**Is archiving a Claude Managed Agents session just `delete` with some flag set? I can't find the option.**

You're looking in the wrong spot: archiving has a method of its own. The TypeScript SDK offers deleting and archiving as two distinct calls under `client.beta.sessions`, and each one takes the session's ID as its argument.

```typescript
// Delete a session
await client.beta.sessions.delete("sesn_011CZxAbc123Def456");

// Archive a session
await client.beta.sessions.archive("sesn_011CZxAbc123Def456");
```

The two lines illustrate alternatives, so call the one that matches what you intend for that session. The argument is the ID string, such as the `session.id` value you get back from `client.beta.sessions.create`. Both methods are part of the beta Managed Agents surface in the `@anthropic-ai/sdk` package.